**Claude Platform on AWS with Claude Desktop on 3P**

Claude Platform on AWS is an inference provider option for Claude Desktop on third-party (3P) mode, the mode that routes inference through a customer-configured provider. It splits billing from conversation terms. AWS bills the usage. The conversations, however, are sent to Anthropic, and Anthropic's Commercial Terms of Service govern them. It is a separate option from Amazon Bedrock, where Amazon Bedrock governs data handling at the endpoint.